Technical accuracy alone is too narrow a measure for a complex financial AI agent, so its metrics should also cover business outcomes and workflow integration success. Such a deployment further needs escalation protocols that send complex cases to specialists automatically on clear criteria, real-time monitoring that spots edge cases or uncertain scenarios calling for human judgment, and comprehensive audit trails of every decision and data source. Anthropic lists these needs in "Building AI agents for financial services" (October 30, 2025), stating that observability and human-in-the-loop mechanisms grow even more critical with complexity.